Typing out a complete file path every time is tedious, yet an MCP tool that operates on local files may require one. A developer could make full paths mandatory for users, at the cost of an unfriendly experience. The better option lets a person say "convert biking.mp4" while Claude works out the full path on its own. In the Model Context Protocol (MCP), the feature that makes this possible is roots, the set of files and folders that the server has been granted access to.